A new hire, Leila, wants Claude Code to walk her through an unfamiliar codebase. She is nervous that it might change a file while she is only exploring, so she keeps ending each message with "please don't edit anything."

A custom agent restricted to the Read tool is the better fit. She creates `.claude/agents/ReadOnly.md`, which starts with frontmatter, a block of settings between `---` lines, and continues with the prompt body:

```
---
name: ReadOnly
description: Read-only agent restricted to the Read tool only
color: blue
tools: Read
---

You are a read-only agent that cannot edit files or run bash.
```

The line `tools: Read` sets the agent's tool set, and the sentence beneath the frontmatter serves as its custom system prompt. Leila then starts Claude Code with this agent:

```
claude --agent=ReadOnly
```